An issued invoice for a Claude Pro, Max, or Ultra plan purchased on the web is final. Anthropic cannot edit it, correct its details, or reissue it. A subscriber can still update billing details in Settings > Billing (claude.ai/settings/billing), but those updates apply to future invoices only and first show up on the next invoice.